# Postmortem: a dependency that never reached `go.sum`

**Setup.** A Claude Managed Agents (beta) session ran in a cloud environment with `limited` networking, which restricts the sandbox's outbound traffic, and `allow_package_managers` set to `true`, which opens `proxy.golang.org` and `sum.golang.org`. Modules from `github.com` and `k8s.io` fetched normally. One dependency hosted on `go.example.com` downloaded but could not be added to `go.sum`.

**Cause.** Under `limited` networking, the two Go services fully serve most modules whose host is a well-known public one, such as `github.com`, `golang.org` or `k8s.io`. Anthropic maintains that list of module hosts. For any other module, dependencies included, `proxy.golang.org` returns only versions it has already cached, and `sum.golang.org`, the checksum service, answers with a 404. Our version was cached, so the checksum lookup alone failed. A version already recorded in `go.sum` would have needed no lookup.

**An attempt that did not help.** We added `proxy.golang.org`, `goproxy.io` and `go.dev` to `allowed_hosts`. Go's module services and sites still accept only some `GET` and `HEAD` requests when listed there, and `allowed_hosts` leaves the module-host list unchanged.

**Fix.** The agent now runs this during the session:

```bash
go env -w GONOSUMDB=go.example.com
```

For a cached version that command is sufficient, with no `allowed_hosts` entry and no `GOPRIVATE`. It stops verification against `sum.golang.org`, so we accepted it only because we trust the host. Anyone who later sets `GOPRIVATE` as well must repeat each of its hosts in `GONOSUMDB`.

**Follow-up.** This module stays out of the environment's `packages` field. Go modules there install before the agent can set either variable, so modules from other hosts get installed in the session.